Developing programs that teach people AI skills, advising clients on AI transformation and running an AI coach are three jobs that one Anthropic customer handles with Claude. The coach is called ProfAI. The company behind it, as described in Anthropic's customer case study, is the AI workforce transformation firm Section, which also uses Claude to inform the content of its upskilling programs.